**Can a mod undo a deny rule or a hook's block?**

Suppose a deny rule refuses one of Claude's tool calls in Claude Code, or a `PreToolUse` hook from any settings file blocks it, and then an installed mod from outside your organization approves that call. By default the approval doesn't reverse the refusal or the block, provided the session has managed settings, a `managed-mcp.json` file, or a Team or Enterprise `/login` as its credential. Those are the conditions under which Claude Code loads its built-in guard by default.